Rafael had Claude Code applying database seed scripts when a server error struck midway through the reply. His fear was that an automatic retry would run a script twice and duplicate rows.

Claude Code avoids that risk by not re-running such a request. The rule covers a server error, dropped connection or stalled stream in an unfinished response, once Claude has completed a text block or tool call, or begun one after its thinking ended. Repeating the request could execute identical tool calls a second time. Claude Code preserves the completed parts, executes the tool calls that Claude finished, and carries the turn forward from their results. The related notice is "The response above may be incomplete".

Before v2.1.199, a mid-stream server error made Claude Code drop the partial output and mark the entire turn as an error.